**My teammate pasted Anthropic's public signing keys into a config file for our Claude login. Good idea? Also, what issuer value should we expect?**

Take the keys out of the config file. For signing in with Claude (in beta), your app should fetch the signing keys from the `jwks_uri` published in the discovery document, the JSON metadata that describes the identity provider, instead of hardcoding them. The three values you need:

```
Discovery document: https://identity.anthropic.com/users/.well-known/openid-configuration
issuer:             https://identity.anthropic.com/users
jwks_uri:           https://identity.anthropic.com/users/jwks.json
```

The issuer includes the `/users` path, so `https://identity.anthropic.com` alone is the wrong value. Load the discovery document, read `jwks_uri` from it, and get the keys from that address.